Vapi MCP lets Claude consult Vapi's own guidance while working on voice agents. Claude can search Vapi's documentation through Vapi's docs provider, and it can load Vapi's best-practice skills. The stated aim is that Claude builds agents the way Vapi recommends. The connector's tool list includes `ask_vapi_docs`, `get_api_schema` and `get_connection_info`. Vapi is a platform for voice AI agents that make and answer phone calls.